A question about events in late 2025 falls inside the period Claude Sonnet 4.6 was trained on, which runs to January 2026, yet past August 2025, the point through which its knowledge is most extensive and dependable. The equivalent point is October 2026 for Claude Sonnet 5.6 and Claude Opus 5.6, and June 2026 for Claude Haiku 5.5 and Claude Fable 5.2. Anthropic calls this date the reliable knowledge cutoff, as distinct from the training data cutoff.